**What is the Helm chart in Claude Managed Agents for? A teammate mentioned it and I haven't used the product yet.**

It's how you run self-hosted sandboxes on Kubernetes. A self-hosted sandbox moves an agent's tool execution out of Anthropic-managed cloud sandboxes and into infrastructure that you control, while Anthropic keeps running the agent itself. When that infrastructure is Kubernetes, use the Helm chart for running sandboxes on Kubernetes. It is also one of three ways to launch one sandbox per session, alongside a spawn script and the SDK poller. Self-hosted sandboxes are in beta on every model and require the `managed-agents-2026-04-01` beta header. Even with sandboxes in your cluster, tool inputs and outputs still flow to Managed Agents on Anthropic's side so that the model can receive results.